Two programs at an amateur observatory touch the same job queue. One is a status page showing members how much image-stacking work is waiting, and the other is the machine in the dome that picks jobs up and runs them. Both currently share a single role.

Claude Platform on AWS divides the work-item routes of an environment between two AWS IAM actions, so each program can get its own:

```text
GetEnvironment
  GET  /v1/environments/{id}
  GET  /v1/environments/{id}/work
  GET  /v1/environments/{id}/work/{work_id}
  GET  /v1/environments/{id}/work/stats

ProcessEnvironmentWork
  GET  /v1/environments/{id}/work/poll
  POST /v1/environments/{id}/work/{work_id}
  POST /v1/environments/{id}/work/{work_id}/ack
  POST /v1/environments/{id}/work/{work_id}/heartbeat
  POST /v1/environments/{id}/work/{work_id}/stop
```

`GetEnvironment` is enough for the status page. Polling is a `GET` request, yet it belongs to `ProcessEnvironmentWork`, which should go only to principals running self-hosted environment workers, here the dome machine.